When an AI support chatbot fails to answer some customer questions, the repair is to locate those questions, improve the chatbot's knowledge and retrain it. Claude can find the gaps by searching and exporting conversations and call transcripts, then fill them by adding or editing links, text or Q&A entries as knowledge sources before retraining. For agents built on Chatbase, this workflow runs through the Chatbase MCP server in the Claude marketplace, where export must be enabled because it starts switched off.